A logging process that records only finished agent messages has no need to assemble text fragments. Even if its Claude Managed Agents connection has previews switched on, it can pass over every preview event and lose nothing from the record, because the stream remains complete and correct through buffered events such as `agent.message`. The events it may safely disregard are `event_start` and `event_delta`, which belong to the beta event deltas feature.